Claude answered every trivia prompt in a quiz-night app's test run, but the grading function crashed on a dozen answers. The developer logged only the exception text for those, then added up tokens from the graded rows to estimate what a full run costs. The estimate is too low.

Those dozen Claude API calls completed and were billed, and billed-but-failed spend is still spend. In an eval runner, attempts that fail before producing a scorable output are written to an errors sidecar, `errors.jsonl`, one line per failed attempt. When the call completed, that line should carry the attempt's `model` and `usage` alongside its failure class and retry count. Spend accounting then adds the `usage` from those error lines to the `usage` from the graded rows in `results.jsonl`.